**Q: Which is the right place for plugin policy for our developers on the Claude Code command line? I've been looking at Plugins & skills in Organization settings.**

For the Claude Code command line, use Claude Code's managed settings. The page you've been looking at, **Organization settings > Plugins & skills**, is how Owners of Claude Team and Enterprise organizations control the plugins that members use in claude.ai and Cowork.

If one plugin has to reach both audiences, meaning members in claude.ai and Cowork as well as developers in the Claude Code command line, you can decide between **Plugins & skills** and managed settings, or use the two together. Organizations that run Claude Desktop on their own model provider are a different case, with separate guidance on MCP, plugins, skills and hooks.